Nonstandard keywords, meaning keywords that aren't part of JSON Schema, mostly return a 400 error in Claude structured outputs, and the error names the keyword. OpenAPI's `nullable` and a custom `x-order` are two examples. Such keywords come from Pydantic's `json_schema_extra`, Zod's `.meta()`, ArkType's `.configure()`, or an MCP server's schema sent as a strict tool (`strict: true`). Some rules differ on Claude 5.5 and earlier models. This fragment triggers the error:

```json
{ "type": "string", "x-order": 1 }
```